**The `subject` field of an MCP server's OAuth access token**

The `subject` field of the OAuth access token tells an MCP (Model Context Protocol) server which person sent a request. The token comes with the request, so the server can read `subject` and check whether that person may use a given handle, the ID of a saved record. The field isn't filled in on its own: until the developer sets it, `subject` is `None` for everyone. It is relevant to servers where people sign in with their own accounts.